**Q: Does `forceLoginMethod` affect whether Claude Code offers the keyless Console sign-in? I'm choosing between `"claudeai"` and `"console"`.**

It does, and the two values behave differently. `forceLoginMethod` is the Claude Code setting that restricts which kind of account people log in with.

With `"claudeai"` in any settings file, Claude Code stops offering the keyless Console sign-in in the sessions that file applies to:

```json
{
  "forceLoginMethod": "claudeai"
}
```

With `"console"` alone, the keyless sign-in isn't closed off, and people can still reach it after a failed login. Setting `forceLoginOrgUUID` in a settings file also stops Claude Code offering the keyless Console sign-in in the sessions that file applies to.